People drift into Owen's weekly online book club late, and his bot misses the cameras of anyone who arrives after it does. He wants it to notice arrivals, departures and a change of who runs the call.

A Zoom Meeting SDK bot learns of these by implementing `IMeetingParticipantsCtrlEvent`, which has the callbacks `onUserJoin`, `onUserLeft` and `onHostChangeNotification`. The meeting-bots guide in the partner-built Zoom plugin for Claude shows `onUserJoin` receiving a list of user IDs, so the code loops over it, looks up each person with `GetUserByUserID(userId)`, and subscribes to their video if needed:

```cpp
void onUserJoin(IList<unsigned int>* lstUserID, const wchar_t* strUserList) override {
    for (int i = 0; i < lstUserID->GetCount(); i++) {
        unsigned int userId = lstUserID->GetItem(i);
        auto userInfo = m_participantsCtrl->GetUserByUserID(userId);
        log("User joined: " + userInfo->GetUserName());
        subscribeToUserVideo(userId);
    }
}
```

`onHostChangeNotification(unsigned int userId)` fires when the host changes.